**Q: Where does the advisor go in Claude Managed Agents? I was about to add `{"type": "advisor"}` to `subagents.predefined_agents`.**

Don't put it there. On the `multiagent_20261001` type, the advisor, a model the agent consults mid-turn, is only ever the `advisor` member. It is never a `{"type": "advisor"}` entry in the roster (`subagents.predefined_agents`). Add it to the same `multiagent` block, next to `subagents` and `workflows`:

```
advisor: {"type": "enabled", "model": ...}
```

Fill in `model` with the advisor's model. If you're moving from the older `coordinator` type, an advisor entry in its `agents` list becomes this member. When you create an agent and omit `advisor`, it's disabled. Managed Agents is in beta, and advisor models aren't available on Amazon Bedrock.